**Test setup**

**Test setup** is the check that a customer-owned bucket must pass before workspaces can use it for Enterprise Frontier Safeguards (EFS), a beta on Claude Platform. Customer-owned storage means your own bucket, set up on Amazon S3 or Google Cloud Storage. When the bucket can't be selected as you create a workspace in the Claude Console, confirm first that it passed **Test setup**. Contact your Anthropic account team if that doesn't help, or if the Console doesn't finish creating the workspace.